A stakeholder review or demo, according to the stakeholder-update skill in Anthropic's product-management plugin, serves to show progress, gather feedback and build alignment. It has five steps: context (the goal and what stakeholders saw last time), demo (what was built), metrics (early data or feedback), feedback (structured time for questions and input), and next steps (what is coming and when the next review will be). The skill advises demoing the real product whenever possible and states that "Slides are not demos."